**Running several tasks at once in Slack**

Someone who wants `@Claude` to work on two things in parallel should start two Slack threads, one per task. A Claude Code user would open another terminal tab for the same purpose. The approach works because Claude Tag maps every thread to a distinct session, with a sandbox that belongs to that session alone.